**Looking ahead, where did the head of Montgomery County Food Bank expect Claude to matter most?**

Scott Burns, President and CEO of Montgomery County Food Bank in Texas, predicted that the main gain would be new capability. In Anthropic's case study he said, "The biggest impact will be the ability to do new and impactful things that I wouldn't have been able to do otherwise." He tied this to how he manages the organization's money: "I'm going to be a much better steward of dollars as a result of this capability." Both statements are his expectation about Claude's future effect at the food bank.